Everything Aiko's script generates for her brand's social accounts reads like a parts list. She wants at least one draft that speaks to how buyers see themselves. The orchestrator-workers pattern, taught in a Python tutorial in the Claude Cookbook (published December 19, 2024), suits tasks that need several perspectives: an orchestrator LLM picks the angles for the input, and worker LLMs write them.

When the tutorial ran a request for an eco-friendly water bottle description, the orchestrator proposed a lifestyle-emotional approach for social media and brand-building, with guidelines calling for an inspirational, story-driven description. The worker assigned to it returned second-person prose about values, identity and joining a movement, with no spec sheet. It opened "More Than Hydration. A Daily Ritual of Change." and closed "Welcome to the movement. Welcome home." Because the orchestrator chooses at runtime, Aiko shouldn't assume that this angle appears for every input.